An account manager at a marketing-automation platform found a customer on Anthropic's list of qualifying companies and wants to record the match in the Claude Console. The form has no field for saying which edition of the list he used. A teammate at another platform sees the field, but her edition isn't among the choices.

The field is **Eligibility list version**, part of offering Enterprise Frontier Safeguards (EFS) to customers. When that control is missing, the Console can't record a list match. For a customer found on the EFS eligibility list, the account manager has to mark the customer with the API.

The second problem has a different fix. When the version you matched against doesn't appear under **Eligibility list version**, first match the customer against the newest eligibility list.